Claude Code's voice dictation, which requires a claude.ai account, offers two ways to use the dictation key. You can hold it for as long as you talk and let go to stop, or you can press it once to begin recording and again to send. Holding is what you get when dictation is enabled without a choice being made. The choice lives in `voice.mode`, as `"hold"` or `"tap"`, so `{"voice": {"enabled": true, "mode": "tap"}}` selects tapping.